**Two switches that must be on for an organization's scvi-tools upload**

Skills and code execution both need to be switched on before the `scvi-tools` skill ZIP file, which adds deep learning-based single-cell analysis, is uploaded for an organization in Claude.ai. This step belongs to the Organization Owner and applies to Team and Enterprise plans. To reach the switches, the owner types "Skills" into the search and clicks the first result within Organization settings.